**Briefing for reviewing attorneys: how far to trust the citations**

*Subject: the worker-classification skill, employment-legal plugin, Anthropic's claude-for-legal repository*

**Where the cites came from.** Before the analysis is emitted, the skill calls for a research-connector pre-flight: a check on whether Westlaw, CourtListener or a research MCP configured by the firm is reachable in the session. If no connector returned results during test research, or none is configured at run time, that fact goes in the **Sources:** line of the reviewer note. No standalone banner appears above the output, so the note is the place to look. Individual citations recalled from training data keep their inline `[model knowledge — verify]` tags.

**What to spot-check first.** For cites drawn from training knowledge, the skill names four pinpoints with the highest fabrication risk:
- ABC-test codifications
- state carve-out subsections, for example California Labor Code §§ 2775/2776/2783
- element counts in B2B (business-to-business) exemptions
- purpose-specific test selection

**What each test block should show.** Expect the test's name, the purpose it governs (federal tax, state wage-hour, unemployment insurance and so on), a pinpoint citation, a currency date, and a table with columns for factor or prong, intake facts and signal or pass/fail. The block also states, from research and not memory, whether the test is multi-factor balancing, conjunctive with every prong required, or hybrid. It ends in a result of Employee-leaning, IC-leaning (independent contractor), Fails prong X, or Uncertain owing to a contested prong.

**Limits of scope.** The skill notes that classification rules vary materially by state and country, and that the test for one purpose, such as federal payroll tax, often differs from the test for another, such as state wage/hour. Work performed in an unanalyzed jurisdiction, or a purpose added later, may leave the analysis inapplicable as written.